Patients message a dental chain's scheduling assistant about symptoms and treatments, and the assistant answers using Claude on Google Cloud's Agent Platform. A developer proposes keeping encrypted copies of these conversations in the chain's own buckets, reasoning that the agreement already signed with the cloud provider for health data makes this fine.

That agreement is a Business Associate Agreement (BAA), and it does not change the rule. The feature the developer has in mind, Enterprise Frontier Safeguards (EFS, in beta), must not be used for traffic that includes protected health information (PHI), even when the customer holds a BAA with its cloud provider. The scheduling conversations that carry PHI therefore stay off EFS. A BAA with Anthropic is a separate matter and closes the door further: a company that has one cannot currently get EFS for its organization on this platform.